**What makes a good CLAUDE.md file: four qualities**

A CLAUDE.md file should record the patterns peculiar to its own project and skip generic advice. Its commands should be ready to copy and paste, and everything in it should match the codebase as it actually stands. The writing should be dense yet readable by people, ideally giving each concept a single line. These qualities are labeled Project-specific, Actionable, Current and Concise, and they are the key principles listed in `templates.md`, a reference file of the claude-md-improver skill from the claude-md-management plugin in the anthropics/claude-plugins-official repository.